The vault credential in the Sentry triage quickstart for Claude Managed Agents holds two tokens for Sentry's MCP server: an access token and a refresh token. Anthropic re-resolves the credential before a session connects. If the access token has expired by then, Anthropic exchanges the refresh token at the token endpoint recorded in the credential. As long as that exchange succeeds, no user action is involved.